**Decision guide: which answer should a Claude Code PreToolUse hook give?**

A `PreToolUse` hook runs before a tool call and controls whether it proceeds. It sets `permissionDecision` inside a `hookSpecificOutput` object, and it can explain itself in `permissionDecisionReason`.

| Goal | `permissionDecision` | Where the reason goes |
| :- | :- | :- |
| Skip the permission prompt, with exceptions such as actions that no mode auto-approves | `"allow"` | Debug log only |
| Prevent the call | `"deny"` | Shown to Claude |
| Have the user confirm | `"ask"` | Can be shown in the permission prompt |
| End the turn and resume the tool later | `"defer"` | Debug log only |

**To stop a call,** you have two routes. Return `"deny"` with a reason, or exit with code 2. Claude Code routes an exit 2 block the same way as `"deny"` and gives Claude the stderr message as the denial reason.

**To involve a person,** return `"ask"`. The prompt carries a label that tells the user which configuration wants confirmation. It reads `[settings]` when the hook comes from any settings file or from agent frontmatter, `[plugin:<name>]` when a plugin supplies it, and `[skill]` when it comes from skill frontmatter. In a `-p` run where no one can answer the prompt and Claude Code denies the call, Claude reads the reason instead, so write it for either reader.

**To pause,** return `"defer"`, which requires non-interactive mode with the `-p` flag.

**To update an older hook,** drop the top-level `decision` and `reason` fields, which are deprecated for this event. Write `permissionDecision: "allow"` for `decision: "approve"`, `permissionDecision: "deny"` for `decision: "block"`, and `permissionDecisionReason` for `reason`.